A grocery-ordering assistant checked out a full cart without asking its user, although the developer had set up approvals for scripts and uploads. She looks for a "purchase" action to add to her list and finds none.

In the beta browser toolset of Anthropic's Python and TypeScript SDKs, purchases, sent messages and accepted terms go through ordinary members (browser actions) such as `left_click` and `type`. The `confirm` callable, which the SDK calls before each call runs, can't pick them out by name. To have a person approve them, it must ask about those members too:

```python
import json

GATED = {"javascript_exec", "file_upload", "left_click", "type"}

def confirm(context):
    if context.member not in GATED:
        return True
    page = json.dumps(context.tab_url, ensure_ascii=True)
    detail = json.dumps(context.input.to_dict(), ensure_ascii=True, indent=2)
    return ask_user(f"Allow {context.member} on {page}?\n{detail}")
```

`ask_user` is her own prompt function. Harmless clicks and typing now prompt as well.